Each of the three review actions a user can choose maps to its own flag. APPROVE uses `--approve`, REQUEST_CHANGES uses `--request-changes`, and COMMENT only uses `--comment`. If the user picks REQUEST_CHANGES, for example, the posting command is:

```
gh pr review $ARGUMENTS --body "YOUR_REVIEW_BODY" --request-changes
```

Here `$ARGUMENTS` holds the PR number or URL, and the review text replaces `YOUR_REVIEW_BODY`. This mapping is defined in step 6 of the `review-pr` command, `.claude/commands/review-pr.md`, in the anthropics/claude-cookbooks repository.